**How `aia-generation` defines an AI impact assessment**

The `aia-generation` skill in Anthropic's ai-governance-legal plugin states that "An AI impact assessment is a documented decision, not a form." By the skill's account, the assessment answers five questions: what the AI system does, how it reaches its outputs, who is affected if it is wrong, what the oversight is, and whether it is okay to deploy.